`user.custom_tool_result` is the event that carries a wrapped MCP tool's answer back to a Claude Managed Agents (beta) session. A wrapped tool is a Model Context Protocol (MCP) server tool declared on the agent as a custom tool, and it is invoked exactly as other custom tools are. First comes an `agent.custom_tool_use` event from the agent. The worker in your self-hosted sandbox then relays the call, if it's allowed, across its open MCP session to the server on your network. Whatever the server responds is what the worker posts as `user.custom_tool_result`.